**Swapping `AnthropicVertex` for the new client looks like a one-line change. Is that the whole move from Vertex AI to Claude Models on Google Cloud (Anthropic managed)? TypeScript.**

The client swap is one step of several. Start by checking data-location needs, because Vertex AI's regional and multi-region endpoints have no equivalent and the location stays `global`. For US-only inference, set `inference_geo: "us"` on each request.

Then complete the first-time setup (a Marketplace subscription, two services to enable, and an Anthropic organization) and grant `roles/claude.user` to the calling identity. Replace the client, which is in beta, and set the project and workspace ID:

```typescript
import { AnthropicGoogleCloud } from "@anthropic-ai/google-cloud-sdk";

const client = new AnthropicGoogleCloud({
  project: "my-project",
  workspaceId: "wrkspc_...",
});
```

Finally, in older model IDs, change the `@` before the date to a hyphen.